**Last night's run went from dozens of dropped thinking blocks to none, and nobody shipped a fix. What happened?**

Look at how many thinking blocks the run actually sent back to the Claude API. The preserved-thinking check only examines `thinking` blocks that are replayed in a later request, so an empty input produces a perfect score. Three things empty it. The first request of a conversation has nothing to replay. Short turns may return no thinking block at all. A harness that strips thinking leaves the check with nothing to look at. If your sample shifted toward openers or brief exchanges, or someone changed the harness, the zero means "untested". Read the replayed-thinking count before the drop count, and do that on every run.